# Why Claude Code refuses to launch a subagent with zero tools

A subagent's definition in Claude Code can include a `tools` list in its frontmatter. Before launching the subagent, Claude Code matches each entry against the tools the subagent could actually use. When every entry fails to match, the subagent would have no means of acting, so Claude Code refuses to start it:

```text
Agent 'code-reviewer' would be spawned with zero tools — refusing. Its tools list resolved to nothing: unrecognized [Grpe]. Fix the agent's tools frontmatter or pass a different subagent_type.
```

The message offers two ways out: repair the agent's `tools` frontmatter, or pass another `subagent_type`.

Failed entries are sorted into three groups according to the cause.

1. **Unrecognized.** No tool has this name. A typo is the usual reason, as with `Grpe` written for `Grep`.
2. **Not available to subagents.** The tool exists, but subagents can't use it.
3. **Matched no tools in this session.** The entry is valid, yet nothing currently in the session fits it. Examples are `mcp__github__*` while no GitHub MCP server is connected, and `Agent` for a subagent that has reached the depth limit.

Some definitions never meet this refusal. One that omits the `tools` field can't trigger it. Two other cases skip the refusal even though the subagent ends up with nothing to use: an empty `tools` list, and a list whose every entry is removed by `disallowedTools`. In both, Claude Code launches the subagent without tools.

The refusal dates from Claude Code v2.1.208. Earlier versions launched a subagent whose entries all failed to match, and the toolless subagent could return an empty or confusing result.